**Three user roles in the commercial-legal plugin, compared**

Part 0 of the cold-start interview, the setup conversation of the commercial-legal plugin in anthropics/claude-for-legal, asks who will use the plugin day to day. The answer fixes the work-product header, the line placed on every /review, /amendment-history and /renewal-tracker output.

| Option | Who it covers | Header |
|---|---|---|
| 1. Lawyer or legal professional | Attorney, paralegal, legal ops working under attorney oversight | "PRIVILEGED & CONFIDENTIAL — ATTORNEY WORK PRODUCT" |
| 2. Non-lawyer with attorney access | Founder, business lead, contracts manager, HR, procurement, with an in-house or outside attorney to consult | "RESEARCH NOTES — NOT LEGAL ADVICE" |
| 3. Non-lawyer without regular attorney access | Someone handling the work alone | "RESEARCH NOTES — NOT LEGAL ADVICE" |

Features do not vary by role. Users in options 2 and 3 keep research, review, drafting and tracking. The cold-start-interview skill has Claude explain two differences to them a single time, without repeating the notice on each output.

The first difference is framing. A non-lawyer receives research for attorney review in place of a verdict such as "GREEN — sign it". The second is a pause before steps with legal consequences: signing a contract, sending redlines to a counterparty, or accepting or declining a renewal. At that point the plugin asks whether an attorney has reviewed the matter and prepares a short brief for that conversation.

The skill grounds this split in what the plugin is good at, namely research, organization and structure, as against licensed legal judgment about a specific situation, which a tool cannot give. It also says that a few hours of a lawyer's time at the right moment usually costs less than the mistake.